Programmatic administration of a Claude organization follows a fixed order. A program first obtains a credential, which is an Admin API key or token, and then calls the API that matches its job. The choices include the Admin API, the Usage and Cost Analytics API, the Analytics APIs and the Compliance API. This sequence holds for a Claude Console organization, where teams build with the Claude API, and for a Claude Enterprise organization, where people use Claude apps such as claude.ai.